No permission prompt appears by default when someone asks Claude in a chat about last month's spending and Claude reads their linked accounts to answer. A prompt does appear before Claude links a bank or unlinks one during a chat. Users who want reads handled differently can change the chat setting for Plaid, the bank-connection network. This behavior covers accounts linked through Personal Finance, the beta available to US users on Pro, Max, and Ultra plans.